**Q: Can overrides be applied to an older version of an agent in Claude Managed Agents? And which version do they build on if I don't say?**

Yes, `agent_with_overrides` accepts an optional `version` next to `id`, and the overrides are applied on top of that version of the agent. This Python example runs version 3 with a different model for one session:

```python
session = client.beta.sessions.create(
    agent={
        "type": "agent_with_overrides",
        "id": agent.id,
        "version": 3,
        "model": "claude-opus-5-6",
    },
    environment_id=environment_id,
)
```

Without `version`, the session builds on the agent's latest version. That default is shared by all three forms of the session's `agent` parameter: the plain string ID, the `{"type": "agent"}` object, and the `{"type": "agent_with_overrides"}` object.